**Somebody seems to have switched analytics API access for our organization. Is there one event for on and another for off?**

There is a single activity type for both directions. In the compliance activity feed, `GET /v1/compliance/activities`, `org_analytics_api_capability_updated` (the `OrgAnalyticsAPICapabilityUpdated` object) records that the organization's `analytics_api` capability was enabled or disabled.

Two booleans tell you which way it went. `previous_value` says whether the capability was enabled immediately before the change, and `current_value` says whether it is enabled immediately after. A record with `previous_value` of `false` and `current_value` of `true` means it was turned on. Both fields are optional and nullable, so code that reads them should cope with a missing or null value.